**Show Logs and Logout (Claude Code VS Code extension)**

Show Logs and Logout are two commands for managing the Claude Code VS Code extension itself. Show Logs displays the extension's debug logs. Logout signs you out of your Anthropic account. Neither has a keyboard shortcut or a listed minimum version. Most of the extension's commands run from the Command Palette: press `Cmd+Shift+P` (Mac) or `Ctrl+Shift+P` (Windows/Linux) and type "Claude Code".